A pull request created with Claude Code ten minutes ago might be missing from an organization's custom usage dashboard, and that gap can be normal. Metrics can take as long as 1 hour to appear, a lag that is there for the sake of consistency. This up-to-1-hour delay is the data freshness behavior of the Claude Code Analytics API, the Admin API endpoint for daily Claude Code metrics.